**Q: Enterprise plan here. How do I limit Claude Tag to certain roles only?**

It takes two steps. First, open **Organization settings > Claude Tag** and set Member Access, the setting that controls who can use Claude Tag, to "Only members whose role allows it". Second, grant the "Claude Tag in Slack" capability to a custom role.

This mode is role-based access, and it's available on the Claude Enterprise plan. Keep in mind that Member Access covers direct messages with @Claude as well as channel mentions, so the restriction reaches both. Claude Tag itself, the feature for tagging @Claude into Slack conversations, is in beta on Team and Enterprise plans.